**New TLS files are on the host, but the MCP tunnel proxy hasn't loaded them**

Fresh `data/tls.crt` and `data/tls.key` files on an added Docker Compose host of a Claude Enterprise MCP tunnel go unnoticed by a running proxy if `mv` or `install` put them there. Creating both containers again loads them. Do that last, once the files copied from the first host have owner `65532` and mode `0600` and no transfer copy remains. The whole sequence is repeated after each certificate renewal or new CA, finishing one added host before starting the next.